**Enterprise Admin Console sign-in (Claude Code 2.1.330)**

Anthropic's Enterprise Admin Console became a sign-in route for Claude Code, Anthropic's agentic coding tool, in version 2.1.330. A member of an organization managed in the console signs in with this command:

```bash
claude auth login
```

After that login, Claude Code applies the organization's settings and uses the organization's cloud provider or gateway.